**Can I discard the error when building a tool?**

*Terse asker:* Go SDK, `NewBetaToolFromJSONSchema`. Safe to write `weatherTool, _ :=`? Seems like static setup.

*Answer:* Keep the error. Building a runner tool in the Anthropic Go SDK can fail, so `err` gets checked before the tool goes anywhere. The three arguments are the tool's name, its description, and then the handler function that runs when Claude calls the tool:

```go
weatherTool, err := toolrunner.NewBetaToolFromJSONSchema(
    "get_weather",
    "Get current weather for a city",
    handler,
)
if err != nil {
    log.Fatal(err)
}
```

In this snippet `handler` is your function, which takes a `context.Context` and your typed input struct. After the check, `weatherTool` can be handed to the tool runner, the SDK's beta feature that runs the tool use loop for you.